**Coming from other orchestration setups, I'd like a tree: a director agent, team leads beneath it, and workers under each lead. Can Claude Managed Agents nest like that?**

No, a multiagent session in Managed Agents (beta) supports a single level of delegation. The coordinator delegates to the agents on its roster, the list declared in its top-level `multiagent` field, and an agent placed on that roster must not carry a `multiagent` configuration of its own. Your team leads would each need one to manage their workers, so the three-tier design is ruled out. Flatten it: put the workers directly on the director's roster, which takes up to 20 entries, and describe in the director's `system` prompt what goes to whom. Each worker can be spawned many times.